**Q: `tool_use` vs. `pause_turn` in the Claude Messages API: can one branch handle both?**

Keep them apart, because each asks for a different reply. With `stop_reason: "tool_use"`, Claude is calling a tool, so you run it and return the result. If the response also holds a server tool call whose result block is still missing, that call completes in a later response.

With `stop_reason: "pause_turn"`, a server-tool loop has reached its iteration limit. To keep it going, send the assistant content back in your next request.

One exception covers both values. A request that enables Resumable Messages, the beta feature in which one turn can span several requests, follows that feature's steps for `tool_use` and `pause_turn` instead.